`StreamResponse<MessageBatchIndividualResponse>` is the type in which the Anthropic Java SDK delivers the results of a Claude Message Batches API batch. It is returned by `client.messages().batches().resultsStreaming(batch.id())`. Open it in a try-with-resources block, then iterate over the individual responses with `results.stream().forEach(...)`.

```java
import com.anthropic.core.http.StreamResponse;
import com.anthropic.models.messages.batches.MessageBatchIndividualResponse;

try (StreamResponse<MessageBatchIndividualResponse> results =
        client.messages().batches().resultsStreaming(batch.id())) {
    results.stream().forEach(response -> System.out.println(response.customId()));
}
```